**What does a search result citation look like?**

*I'm writing a parser for Claude's Messages API responses. Which fields should I expect when Claude cites one of my `search_result` blocks?*

The `type` is always `"search_result_location"`, and six more fields come with it: `source`, `title`, `cited_text`, `search_result_index`, `start_block_index` and `end_block_index`. An example:

```json
{
  "type": "search_result_location",
  "cited_text": "Rate Limits: The API allows 1000 requests per hour per key.",
  "source": "https://docs.company.com/api-guide",
  "title": "API Documentation",
  "search_result_index": 0,
  "start_block_index": 1,
  "end_block_index": 2
}
```

`source` and `title` say which document was cited, `search_result_index` locates it among the search results in your request, and the two block indices mark the slice of its `content` array whose text appears in `cited_text`.